The `*.rbi` and `*.rbs` files in the Anthropic Ruby SDK are type definitions that are not used at runtime. RBI is the format that Sorbet reads. The package follows SemVer (semantic versioning) conventions, and under its policy, improvements to these definition files are considered non-breaking changes.